An engineering team's archive tool downloads session transcripts page by page. It handles hundreds of sessions cleanly, then gets a 400 partway through one enormous session. The developer has rechecked every parameter and found no mistake.

There may be none. In the Compliance API on Claude Platform, local sessions are those that run on users' machines, as opposed to remote sessions, which run in the cloud. The local session messages endpoint can answer 400 when a page of a very large session's transcript is too big to read, even though all parameters are valid.

The response identifies itself through `error.details.error_code`, whose value is `transcript_page_read_limit_exceeded`. The message also states that a page of the session's transcript is too large to read. The tool should detect that code, keep it separate from parameter errors, and avoid sending the identical request again.